A record of what each agent did, known as an audit trail, is one of the oversight features Anthropic offers to companies giving agents access to real systems. Scoped permissions, identity management and execution tracing come built in, and a company's existing access controls can be integrated. These features belong to Claude Managed Agents, Anthropic's suite of agent APIs.